**Q: I read that claude-md-improver evaluates files "against templates". Where would I find those, and how are they organized?**

The templates are in `references/templates.md`, a reference file that the claude-md-improver skill links to from its `SKILL.md`. They are CLAUDE.md templates organized by project type. The skill belongs to the CLAUDE.md Management plugin in the GitHub repository anthropics/claude-plugins-official, where its main file is `plugins/claude-md-management/skills/claude-md-improver/SKILL.md`.

CLAUDE.md files carry project context for Claude Code, and the skill's description says it "evaluates quality against templates" before it outputs a quality report. The templates file is separate from `references/quality-criteria.md`, which holds the detailed rubrics for the quality criteria.